**Q: I came across something called Pyvar Alm while browsing Claude plugins. What is it, and what do I actually get if I add it?**

Pyvar Alm is a plugin listed on the Claude marketplace at claude.com, and it contains a single skill, named `pyvar-alm`. That skill runs pyvar's 33 ALM (asset-liability management) and balance-sheet functions, and it runs them on the live pyvar.com API. The marketplace listing for Pyvar Alm offers an "Add to Claude" link and shows `pyvar-alm` as the only item under "What's included", labeled as a skill. Its one-line summary also gives the count of 33 functions.